**Q: How do I tell when Fusion has finished generating a toolpath, and does it refresh on its own after I edit a parameter?**

The CAD adapter reference in the Claude for Manufacturing plugin says the future returned by `generateToolpath` is unreliable, so a script should not wait on its return. Poll `op.isGenerating` and `op.hasToolpath` on the operation instead.

On the second point, a parameter edit does not invalidate an existing toolpath. Call `clearToolpath` before regenerating; otherwise the old path is read as if it were the new one. Both behaviors were observed on the live Fusion connector, and the reference lists them among the things that break a naive script.